**After adding a second Docker Compose host to our Claude Enterprise MCP tunnel, how do I confirm that both hosts serve requests?**

Read the proxy log on each host, and keep repeating the test tool call (a member asking Claude to use one of the connector's tools) until every host has shown a new `request completed` line. On each host, from the deployment directory and within 2 minutes of a call:

```bash
docker compose logs --since 2m mcp-proxy | grep "request completed"
```

Installs spread over several Kubernetes clusters follow the same rule: one log check per cluster. The exception is when the procedure you're following names a specific install to test, in which case you test that install.